TLS for the egress gateway is an example of a self-hosted Claude Managed Agents setting that has to be undone before a rollback, while the new release is still running. If you added settings after upgrading, find each one's rollback steps in the documentation shipped in the new archive. That archive's `CHANGELOG.md` lists extra work for going back from each release. Keep a record of every setting that you undo.